**Do I need to replay the whole Activity Feed when a Security posture result in the Compliance API has an attestation we never stored?**

A full replay isn't needed. This is row 10 of the daily check's decision table, and the starting point depends on what you hold for that control:

- With stored activities for the control, read again from the newest one.
- With none stored, read from the response's `attested_at`, inclusive.

If the 15 days counted from `attested_at` pass with nothing, store and flag a placeholder for the missing activity. On your first run for the organization, store it at once with no review.

Should an activity arrive later with a `created_at` equal to that `attested_at`, replace the placeholder with it. Compare the two values as times, not as strings.